Only the winner appears in the draft report for a veterinary clinic's appointment-note summarizer on the Claude API. The practice manager asks how close the runners-up came and what else the developer attempted.

A report from a measured latency-optimization search, which compares many changes on an eval, covers both questions. Under its results it shows a plot or table of every configuration, where a configuration is one combination of model, effort and thinking. The manager can then see the chosen setup among all the others that were swept.

For the record of what was tried, the report uses the options table, which has one row per lever (candidate change) looked at, with its status, result and note. The developer adds the full configuration table beneath the results and puts the options table in the "what was tried" position.